**Resumable Messages model support by family**

Resumable Messages, the Claude Platform beta that lets a request pause with or without streaming, supports these models:

* Opus: `claude-opus-4-8`, `claude-opus-5`, `claude-opus-5-5`, `claude-opus-5-6`
* Sonnet: `claude-sonnet-5`, `claude-sonnet-5-5`, `claude-sonnet-5-6`
* Haiku: `claude-haiku-5-5`
* Fable: `claude-fable-5`, `claude-fable-5-1`, `claude-fable-5-2`
* Mythos: `claude-mythos-5`, `claude-mythos-5-1`, `claude-mythos-5-2`

That makes fourteen model IDs in five families. The beta header for the feature is `resumption-2026-10-08`.